A stray `ANTHROPIC_API_KEY` silently takes priority over Workload Identity Federation, which authenticates to the Claude API with short-lived tokens, because the Anthropic SDK ranks the key above the federation tiers. Check the container environment, CI secrets and shell profiles for leftovers. SDK debug logs reveal which credential source won, and so does this CLI command when run from inside the workload:

```bash
ant auth status
```